**I'm tagging outbound traffic in our monitoring by vendor. What does a request URL look like for the Anthropic-operated Claude offering on Google Cloud?**

Match on the host `claude.googleapis.com`. Requests to Claude Models on Google Cloud (Anthropic managed) go there. Two more traits mark the URL: it includes your workspace ID, and it ends in a Claude API path, such as:

```
.../invoke/v1/messages
```

A rule that looks for `aiplatform` hosts won't catch this traffic, since those hosts serve Claude Models on Google Cloud (Google managed). A rule for `api.anthropic.com` won't catch it either, because calling that host with an API key uses neither Google Cloud offering.